# Questions and Answers: Anthropic's Survey on Enterprise AI Agents

**What is "How enterprises are building AI agents in 2026"?**
It is an article Anthropic published on December 9, 2025. It gives the main findings of a longer document, the 2026 State of AI Agents Report.

**Who ran the survey, and who answered?**
Anthropic partnered with Material, a research firm. The respondents were over 500 technical leaders across industries and company sizes.

**What did the survey set out to learn?**
It had two aims: to understand how organizations were deploying agents at the time, and to find where they saw opportunity ahead.

**Did developers save time only on writing code?**
No. Organizations reported time savings across the entire development lifecycle. Code generation, documentation, and code review and testing each came in at 59%, and planning and ideation came in at 58%.

**What made scaling agents difficult?**
The data pointed to three primary challenges. Integration with existing systems ranked first at 46%. Data access and quality followed at 42%, and change management needs stood at 39%.

**Were organizations getting economic value despite those challenges?**
Most said so. The share of organizations reporting measurable economic returns from their AI agent investments was 80%, and the article describes those returns as already being delivered.